**Protecting a comment you cannot see**

Saving an attestation could delete a comment that the person saving has no way to view. To prevent that loss, claude.ai blocks the save intentionally, whether the member switches the attestation to a different value or renews it with the value that it already has. This deliberate block is a refused save on the Security posture page, and changing what is selected in the dialog box is not a way around it.